"Never let a failed check or unverified span pass silently" is the instruction Claude follows when presenting extraction results from clinical notes. Every note-and-field pair gets its own row, with columns `note_id | field | value | presence/temporality/experiencer | span | check`. Beneath the table sits a summary of how many fields were requested, populated or null, the passed and flagged results for each `check.kind`, and any terminology `via` that had no connector. This is the report step of clinical-note-extract, from Anthropic's anthropics/healthcare repository.